A ski-rental chain's pricing agent runs a forecasting script that calls the Claude API with the resort operator's key, and nobody has found a way to run that script outside the sandbox. Claude Managed Agents (beta) has a fallback for `limited` cloud sandbox code in this position: the list of trusted organizations. The session's organization, meaning the one that runs the session, adds the resort operator to its list. The operator's access tokens and API keys then work in the chain's sandboxes just as the chain's own do.

The risk is that malicious code in a sandbox can send the chain's data to any trusted organization, so the operator belongs on the list only if the chain trusts it with everything in those sandboxes. Calls that fail with a key from any organization, and calls that trigger another organization's Claude Code routine, must still be moved out.